**Q: Do I need one skill for DPAs that customers send us and a separate one for vendor DPAs?**

No. In the Privacy Counsel Plugin (`privacy-legal`) from Anthropic's claude-for-legal GitHub repository, review of a data processing agreement (DPA) is bi-directional. A single skill, `dpa-review`, covers customer DPAs and vendor DPAs alike, so you run the same command whichever kind of agreement you have:

```
/privacy-legal:dpa-review customer-dpa.pdf
```

The direction is auto-detected, or it can be asked about. The skill compares the agreement term by term with your playbook, proposes redlines and runs a policy consistency check. Like every output of the plugin, the result is a draft for attorney review, not a legal conclusion.